**Troubleshooting: an MCP server is missing when Claude Code starts in another project**

**Symptom.** You registered an MCP (Model Context Protocol) server named `claude-code-docs` with `claude mcp add`. It works in one project, but it is not active in a second one.

**Likely cause.** The server was saved at `local` scope, the default, which covers only you and only the project where you added it.

**Diagnosis.** From the original project, ask Claude Code which scope has the definition:

```bash
claude mcp get claude-code-docs
```

You can also look on disk. A `local` server sits in `~/.claude.json` beneath that project's entry, while a `user` server sits in the same file under the top-level `mcpServers` key. A `project` server is in a different file, `.mcp.json` in the project root, and is available to everyone who clones that project.

If `~/.claude.json` is not where you expect, two cases move it. Windows keeps it at `%USERPROFILE%\.claude.json`, usually `C:\Users\YourName\.claude.json`. A shell with `CLAUDE_CONFIG_DIR` set uses the `.claude.json` inside that directory.

**Fix.** Scope is fixed when a server is added, so remove the entry and re-add it at `user` scope. No hand editing of the files is needed.

```bash
claude mcp remove claude-code-docs --scope local
claude mcp add --scope user --transport http claude-code-docs https://code.claude.com/docs/mcp
```

The removal ensures that only one definition exists afterward. At `user` scope the server is active in every project you open, and it stays private to you.